Nomvula leads a small team that runs search for an engineering firm's project archive. Staff complain that the best document is buried, and a developer proposes asking Claude to reorder results. She wants to know what the change costs before approving it.

The proposal is LLM-based re-ranking, taught in the Claude Academy course "Claude with Amazon Bedrock": after the vector and BM25 results are merged, Claude sorts them by relevance to the question. The benefit is significantly better search accuracy, which comes from Claude's understanding of context and relevance. The cost is higher latency, because the retriever (the code that runs the search) must wait for Claude's response. If Nomvula accepts that wait, her developer should have Claude return pre-assigned chunk IDs instead of full text, which is much faster.